**Can Claude pull numbers from Rystad Energy's data?**

I'm an analyst and we pay for Rystad Energy. Is there any way to just ask Claude a question and get Rystad figures back, without exporting spreadsheets first?

Yes. The Claude marketplace lists a plugin called Rystad Energy - Ask Data, which connects Claude to Rystad Energy's databases, known as data cubes. According to its listing, the plugin extracts data intelligence across all energy markets. You phrase an analytical question in plain language, and the numbers come back inside the Claude conversation. Those numbers are drawn from Rystad's proprietary datasets, with UCube and PowerCube named as examples alongside other product cubes. The queries run against the data in your Rystad subscription.